A product designer wants a collapsible panel showing the agent's reasoning in a chat app built on Claude Managed Agents. She has seen a thinking event in the logs and asks an engineer to display its words.

There are none to display. The `agent.thinking` event carries no text. It signals that work has started, and it does not contain the reasoning content, so a `thinking.text` field does not exist.

The assistant-ui × Claude Managed Agents quickstart in anthropics/claude-quickstarts accounts for this. Its reducer, the function in `lib/managed-agents/reducer.ts` that maps session events to chat messages, renders an empty reasoning part for `agent.thinking` on purpose. An empty part there is the intended result rather than lost data, and the quickstart's setup guide says not to wire up a component that displays `thinking.text`.